**Halfway through paging Safety Cases I want to flip the sort order and carry on from the same spot. Allowed?**

No. In the Safety Cases API (beta, part of the Compliance API), a `next_page` value belongs to one list result. If you send it with different filters or a different order, the API rejects it with a 400 error. Start a fresh list with the new order. For the same reason, don't carry `next_page` over to a later polling run.

Within one list, send each response's `next_page` as the `page` parameter and keep going until `next_page` is `null`. The number of items tells you nothing about the end: a short or even empty page can still have `next_page` set. Lists of Safety Notices, Anthropic's messages about your Safety Cases or organization, page the same way.